Before recommending a tool to his team, an operations manager at a wealth management office has to list what it actually covers. His advisers look up data fields, weigh funds against each other, filter long lists, write overviews and check ratings.

The Morningstar plugin for Claude includes five skills, each aimed at one kind of task:

- `datapoint-finder` finds official Morningstar datapoint names.
- `fund-comparison` compares exactly 2 funds or ETFs.
- `fund-screener` screens funds or ETFs by Morningstar category, ratings, fees, assets, returns or risk.
- `fund-summarizer` summarizes a fund or ETF.
- `medalist-rating-analyzer` analyzes a fund's Morningstar Medalist Rating.

Those five skills line up with the five jobs on the manager's list. They come together in one plugin, whose analysis uses Morningstar's proprietary data and research through the Morningstar MCP server.